**Orientation for Experienced Terraform Users: What Carries Over and What to Learn About the Anthropic Provider**

If you already run Terraform, much of the Anthropic Terraform provider will feel routine. It exists so that Claude Platform resources can be kept as code and changed through the review, plan and apply workflow you already have.

**What carries over.** Once you are signed in, the command sequence is the standard one:

```bash
terraform init
terraform plan
terraform apply
```

`terraform init` fetches the provider from the Terraform Registry. After the apply, plan again and expect `No changes`. A proposed change that you did not make is something to report as a bug, in the GitHub issues of `anthropics/terraform-provider-anthropic`.

**What to learn.**

*The provider is a beta.* Resource types and arguments can shift while the beta lasts. With the lock file committed, you choose when those shifts reach your configuration.

*Agent edits create versions.* In Claude Managed Agents, an agent combines a model, a system prompt and tools, and `anthropic_beta_agent` manages it. Each change to that resource publishes a new version on the server. The resource exports `version`, which you can use for pinning.

*Destroy is blocked at first.* Deletion protection is the default, so `terraform destroy` stops with an error until you disable it. Add `deletion_protection = false` to each resource block, apply that edit with `terraform apply`, and only then run `terraform destroy`.

*Destroy does not always delete.* An `anthropic_beta_environment`, the cloud container for an agent's tools, is deleted. An `anthropic_beta_agent` is archived instead.